**The mirror still shows the old title**

Ingrid keeps a local copy of her department's Claude chats and rewrites a record only when its last-changed time has moved. A manager retitled a conversation yesterday, and Ingrid's copy still shows the previous name.

Her check depends on the chat-level `updated_at` timestamp in the Claude Compliance API's Get chat messages response (`GET /v1/compliance/apps/chats/{claude_chat_id}/messages`). That timestamp is updated when the chat receives a new message, when it is moved into or out of a project, and when it is deleted in claude.ai. Other edits, such as renaming the chat, are not guaranteed to change it.

The timestamp remains a sound trigger for those three events. To catch a rename, Ingrid compares the response's `name` field with her stored title, even when `updated_at` is unchanged.